A high school computing teacher lets students try a raw, base language model. They type a question, and it does a poor job of answering. A student asks why Claude handles the same kind of request so much better.

The explanation lies in the stages of training, as set out in an evaluation answer in the Claude Cookbook guide "Retrieval augmented generation" (July 2, 2024, from the period of the Claude 3 models). A pretrained LLM, or large language model, is first trained on unlabeled text. A model at that stage is not inherently good at following instructions or answering questions. Claude has had additional training and fine-tuning, including a method called RLHF, which makes it more capable at various tasks.

For a class activity that depends on instructions being followed, the teacher has a reason to choose Claude over a model that is only pretrained.